A recipe-scaling agent for craft breweries gets fresh tokens through a helper that reopens the live token file and writes over it. The agent could read the file while it is only partly written.

For Linked billing customer tokens (Claude Platform OAuth, in beta), the fix is to write a new file with mode `0600` and rename it over the old one, so the agent never reads half a file. This Python runs in the sandbox as the agent's user, with `json`, `os` and `tempfile` imported:

```python
body = {"type": "oauth_token", "access_token": token, "expires_at": expires_at}
handle, temporary_path = tempfile.mkstemp(dir=credentials_dir)  # mode 0600
with os.fdopen(handle, "w") as temporary_file:
    json.dump(body, temporary_file)
os.replace(temporary_path, credentials_dir / f"{profile}.json")
```

Here `credentials_dir` is the `credentials` directory, with mode `0700`. `tempfile.mkstemp` creates the temporary file there, `json.dump` fills it with the brewery's token, and `os.replace` swaps it in under the profile's name.